Archera is a connector listed in the Claude marketplace on claude.com. It links Claude to a company's commitment portfolio across AWS, Azure and Google Cloud, meaning holdings such as Reserved Instances, Savings Plans and Committed Use Discounts. With that link in place, users can plan, analyze and act on their cloud commitments by asking Claude in plain language, without opening a dashboard.